`"thinking"` and `"text"` are the two `block.type` values that Python code checks when a Claude API response includes thinking. Both kinds of block sit in `response.content`, and each keeps its content under a different attribute: a `"thinking"` block under `block.thinking`, a `"text"` block under `block.text`. The loop branches on the type before reading either attribute.

```python
for block in response.content:
    if block.type == "thinking":
        print(f"Thinking: {block.thinking}")
    elif block.type == "text":
        print(f"Response: {block.text}")
```